**Q: My goal descriptions in Claude Code used to run into a length cap. Has `/goal` gotten any better lately?**

Claude Code 2.1.354 improved it in three ways. `/goal` takes up to 8,000 characters, up from 4,000. Claude stops sooner once the goal is met. It also says when only a limit, such as "or stop after 20 turns", ended the goal.

That release also extended a different command, `/doctor prompt-audit`. It checks saved memories and finds writing-style rules, such as "sacrifice grammar", that according to the changelog make Claude's writing worse.